The argument of `client.Messages.CreateStreaming` in the Claude API C# SDK is a `MessageCreateParams` object, which describes the request. In this haiku example, `Model` is `"claude-opus-5-6"`, `MaxTokens` is `64000`, and `Messages` contains one `UserMessageParam` whose `Content` is the prompt.

```csharp
var parameters = new MessageCreateParams
{
    Model = "claude-opus-5-6",
    MaxTokens = 64000,
    Messages = [new UserMessageParam { Content = "Write a haiku" }]
};
```

The object is then passed as `client.Messages.CreateStreaming(parameters)`.